**Q: I only have the full endpoint address for our Claude setup in Microsoft Foundry. Does the Anthropic SDK still make me supply the resource name too?**

No, and you shouldn't supply both. The Foundry client takes an API key plus one of two mutually exclusive parameters. With `resource`, the SDK constructs the address itself as `https://{resource}.services.ai.azure.com/anthropic/`. With `base_url`, you hand it the complete URL directly. In Python:

```python
import os
from anthropic import AnthropicFoundry

client = AnthropicFoundry(
    api_key=os.environ.get("ANTHROPIC_FOUNDRY_API_KEY"),
    base_url="https://example-resource.services.ai.azure.com/anthropic/",
)
```

Passing `resource="example-resource"` in place of the `base_url` line produces the same address. Notice that the base URL ends at `/anthropic/`. One language caveat: the `ANTHROPIC_FOUNDRY_BASE_URL` environment variable replaces the resource name in every SDK except C#.